**Q: Do I have to drop advisors and outcome evaluations if my session uses async tools?**

No. Claude Managed Agents (beta, header `managed-agents-2026-04-01`) supports both advisors and defined outcomes in sessions with async tools. The limit is narrower than that: async tools don't apply to an advisor model's own thread or to the thread of an outcome evaluation.

Expect one visible effect with advisors. A thread stays `running` while it consults an advisor model, and a message can wait for the advice. If a message seems slow to be handled during a consultation, that wait is a possible reason.